A Java service at a catalog-enrichment company registers each new client with Anthropic, while an operations engineer sometimes does the same job from the command line. A furniture wholesaler will apply to Anthropic itself, and the two engineers disagree about which field to set and what it's called.

For a customer who applies to Anthropic for Enterprise Frontier Safeguards (EFS), the platform creates a user profile with `access_type` set to `application`. The name varies by tool:

| Tool | Name |
| --- | --- |
| Java, PHP | `accessType` |
| C#, Go | `AccessType` |
| CLI | `--access-type` |

Both engineers should first check whether the wholesaler already has a user profile, because one is created only if the customer has none. Should the wholesaler serve Claude to its own customers, the platform uses two user profiles for it.